**Worked example: one blog post under the `/seo-audit` checks**

The `/seo-audit` skill, part of the Marketing plugin in Anthropic's anthropics/knowledge-work-plugins repository, evaluates a site's key pages: the homepage, top landing pages and recent blog posts. Suppose a hypothetical informational post about sourdough starters is measured against its criteria.

1. **Title tag.** The post's title tag is 72 characters long. The skill wants it present, unique, within 50-60 characters and containing the target keyword, so the length fails.
2. **Meta description.** It runs 155 characters, inside the 150-160 range, but it has no call to action, which the checklist requires along with being compelling.
3. **Headings.** The page has two H1 tags, the top-level heading. Exactly one is allowed, and it should include the primary keyword. The H2 and H3 subheadings should form a logical hierarchy, with secondary keywords where natural.
4. **Keyword usage.** The primary keyword first appears at word 140. It belongs in the first 100 words and should recur naturally without being over-stuffed.
5. **Internal links.** The only link reads "click here". The skill checks that pages link to related content with descriptive anchor text, and it identifies orphan pages.
6. **Images and URL.** One photo lacks alt text, although all images need descriptive alt attributes, with keywords where relevant. The URL passes, since it is clean, readable, includes keywords and has no excessive parameters or depth.

The content gap analysis adds a further test. At 250 words, the post counts as thin content, because it falls under 300 words for an informational query. Had it gone 12+ months without an update, it would also be flagged as a freshness problem that may be losing rankings.